**Does property order matter in a schema for a list of items?**

*I thought order in a JSON schema was cosmetic. My list of action items, each ending in a long `note`, comes back from Claude with a single entry, and a teammate blames the order. Really?*

Your teammate has a point. In JSON outputs from Claude structured outputs, on supported models such as `claude-sonnet-5-6`, an array can stop after its first item when each item's last property is long free text. Make that property required, allow `null` if your input might lack it, and list a short required property after it. This item schema assumes that every item has a note:

```json
{
  "type": "object",
  "properties": {
    "task": {"type": "string"},
    "note": {"type": "string"},
    "owner": {"type": "string"}
  },
  "required": ["task", "note", "owner"],
  "additionalProperties": false
}
```